Assume that a session can read the secret its self-hosted runner starts with, and possibly the runner's environment variables and any file readable by the runner's account. The cause is that Claude Code sessions execute as the runner's user. Several tokens found there, including the runner's secret and certain session tokens, remain valid even when a request bypasses the self-hosted Agent Proxy, which is in public beta. The defense is to leave the egress rule on runner traffic enabled and to cut back runner privileges, secrets, and host access.